**Q: I figured that turning on `include_inherited` fills in every Claude Tag setting, so nothing comes back null. Is that how it works?**

Not for every field. With `include_inherited`, the fields of `BetaClaudeTagSettings` in the beta Claude Tag API fall into three groups:

- `enabled` and `guest_policy` are never null.
- `instructions`, `model` and `environment_id` are null when no settings level sets them.
- `reply_mode` is null unless the channel itself stores one.

Only two fields are therefore guaranteed a value. `reply_mode`, which describes how Claude takes part in a Slack channel, is stored by a channel alone. The object whose members are all non-null under `include_inherited=true` is a different one, `BetaClaudeTagSettingSources`, which reports the level each value comes from.